**My deserializer crashes on a missing `refresh_token_expires_in`, but only for some customers' Claude token responses. Server bug?**

No, the field is conditional, so mark it optional. On a `billing:attribution` connection in Claude Platform OAuth (beta, and perhaps not fit for production), `refresh_token` is returned only when the customer approved the `offline_access` scope. `refresh_token_expires_in`, the number of seconds until that refresh token expires, accompanies it and is absent whenever there's no `refresh_token`.

The customers who trigger your crash approved a connection without `offline_access`. To get refresh tokens, request the scope `billing:attribution offline_access`. A billing connection allows `offline_access` only together with `billing:attribution`, never by itself.